# Decision Guide: Which Mapbox Connector Project Matches Your Need?

Mapbox describes its offering as location infrastructure for AI, with live maps, place search, routing and current location data for building agents and apps that understand the physical world. The Mapbox connector brings that infrastructure to Claude. Its listing in the Claude marketplace suggests projects that suit different needs.

**Do you have technicians to send to jobs?** Ask for a dispatch dashboard. As the listing describes it, technicians and the day's jobs share a single map, each job goes to the person who can actually arrive fastest by real drive time, and all routes are drawn.

**Do customers need to find your nearest location?** A store locator is the match. The listing says it shows every location together with its 10-minute drive area, and customers can enter any address to find the closest one.

**Do you want a place to look at and move around?** Request an immersive 3D map by naming a place and a mood. With the Monza circuit at dusk, the listing's own example, the outcome is an interactive 3D scene whose camera orbits the track.

**Are you checking whether a particular tool exists?** Names on the connector's tool list include `area_tool`, `bbox_tool`, `bearing_tool`, `buffer_tool`, `centroid_tool`, `convex_tool`, `destination_tool`, `difference_tool`, `distance_tool`, `intersect_tool`, `length_tool`, `midpoint_tool`, `nearest_point_tool` and `nearest_point_on_line_tool`, along with `feedback_tool` and `list_public_tokens_tool`.